**Do two changes have to be simultaneous to conflict?**

*Maybe a silly question! When people say "conflict" about memory in Claude Managed Agents self-hosted sandboxes, do they mean two writes at the very same instant?*

No, the window is the gap between syncs. Your worker keeps a local copy of each memory store in the sandbox and syncs it with the store. A conflict is a memory that changed both in the store and in the sandbox since the previous sync, whatever the exact timing within that gap.

Deleting counts as changing. A memory updated in the store and removed in the sandbox is a conflict, and so is the reverse. For stores attached with `access: "read_write"`, the worker resolves it at the next sync. Memory stores in self-hosted sandboxes are in beta.